A data engineer named Tomasz is designing a table that records every action a browser agent takes. He has two questions: which characters can appear in each call's identifier, and how can he tell who triggered the call?

In the Claude Messages API, the tool use blocks for the browser actions `file_upload`, `find`, `form_input` and `get_page_text` answer both. Their `id` field is a string that matches this pattern:

```
^[a-zA-Z0-9_-]+$
```

An identifier therefore has one or more characters, drawn from upper- and lowercase letters, digits, underscores and hyphens. Tomasz can use the same expression as a check on his column.

The `caller` field, of type `ToolUseCaller`, covers his second question. It says which party invoked the tool call: the model directly, or a server tool acting on the model's behalf. All four block types include it.